An operations manager at a retail chain finds that changes to the company's Claude Code group settings are being rejected with HTTP status 400. He assumes there is some cleanup he can run himself and starts looking for old versions to purge.

No such cleanup exists for this case. The beta Claude Code Managed Settings API returned `settings_history_limit_exceeded`, which means the organization has reached its settings history limit, a cap on stored versions of its settings documents. The error's `details` object, of type `BetaSettingsHistoryLimitExceededErrorDetails`, repeats the code:

```json
{ "error_code": "settings_history_limit_exceeded" }
```

Nothing in the API or in claude.ai lowers the count of stored versions, so the organization must contact support. This differs from the settings document limit, where an owner can remove unused documents in claude.ai as long as the history limit has not been reached.